**Ask permissions in Claude Code**

Ask permissions were added in Claude Code 1.0.72 on August 11, 2025. They let a user have Claude Code always ask for confirmation before using specific tools, so each use of a chosen tool came with a request for approval. The feature was configured through a slash command typed inside Claude Code:

```
/permissions
```